Windsor.ai for Social Ads is a plugin in the Claude marketplace, made by Windsor.ai. With it, a user can create, change and report on paid social campaigns from inside Claude, with the work going through Windsor.ai. Five advertising platforms are covered: Meta Ads (which takes in Facebook and Instagram), TikTok Ads, LinkedIn Ads, Pinterest Ads and Snapchat Ads.